**Post-incident review: a nightly Claude API job stopped while two others kept running**

**Summary.** During a membership cleanup of our Claude Platform organization, an engineer who had changed teams was removed from the reporting workspace. A workspace is a division of the organization with its own members, API keys and limits. Soon afterward one of three nightly jobs lost access to the Claude API.

**What differed between the jobs.** The engineer had set up all three, each with a different type of key.

| Job | Key type | Result |
| --- | --- | --- |
| Summaries | The engineer's personal key | Stopped shortly after the removal |
| Tagging | Service account key that the engineer created | Unaffected |
| Exports | Workspace key (a legacy key with no owner) | Unaffected |

**Cause.** A personal key follows its user, so it stops working in a workspace shortly after that user leaves it. A service account key follows the service account. Removing its creator changes nothing, and it stops in a workspace shortly after the service account itself is removed from that workspace. An ownerless workspace key continues to work. A fourth case did not arise here: a key in the Claude Code workspace is bound to the member who created it and stops when that member is removed.

**How it could have been worse.** Had the engineer been removed from the whole organization, the personal key would have been archived. Archived keys are not restored, so even a re-invitation would have required new keys.

**Actions.**
1. Move the summaries job to a service account key.
2. Continue the periodic membership audits, so that only appropriate users have access, and check key types before each removal.
3. Watch workspace-level consumption in the Usage and Cost Analytics API after each cleanup.